**The QUESTION variable in the customer support example**

QUESTION is one of two variables, alongside DOCUMENTS, in the customer support prompt template used by the Claude Cookbook recipe "Generate synthetic test data for your prompt template" (August 2024). In the example output of the Python notebook, which is set to `claude-sonnet-5-5`, Claude's plan described QUESTION as something a human customer would type into a chat widget or support form. The plan called for a casual message, one to a few sentences long, perhaps showing a bit of frustration or leaving out some context.